**Q: We run everything on Google Cloud. To call the Claude API without API keys, would we have to sign up for some Anthropic identity product first?**

No new identity system is needed. Workload Identity Federation (WIF) authenticates your workloads to the Claude API with short-lived OpenID Connect (OIDC) tokens, and those tokens come from an identity provider (IdP) that your organization already operates. Google Cloud qualifies, as do AWS IAM and any standards-compliant OIDC issuer.

WIF applies to workloads that call the Claude API directly. If you call Claude through a cloud platform's own endpoint, use that platform's credentials instead. Federated authentication is also only as strong as the IdP that signs the tokens, so keep using the controls your IdP offers, such as conditional access and audit logging.